Portfolio-rebalance-review, a skill in Anthropic's Claude for Financial Advisors plugin, sets format rules for the saved portfolio it builds in the analytics platform. Weights and market values are never mixed within one account. Weights are expressed as fractions that sum to 1.0 against a per-account value. Any figure that Step 1, the step that pulls performance and holdings, did not gather becomes a question for the advisor, and the skill does not let Claude fill in a number for it.